An operations lead has connected her firm's custodian but no portfolio platform, and she wonders what meeting prep will show. In the `/pre-meeting` skill of Anthropic's Claude for Financial Advisors plugin, a connected custodian contributes open account alerts and scheduled transfers. Where it supplies the shared figures, it also provides accounts and AUM (assets under management), holdings, cash, gains, large flows, distribution activity and tax-loss harvesting candidates from positions with unrealized losses. A note beside Total AUM says that it covers the custodian's accounts only, so a partial total never reads as the household's.

Two gaps remain. A custodian reports no RMD (required minimum distribution) status, which comes from the CRM or the advisor. It also supplies no performance vs. benchmark and no drift, so with no portfolio platform connected those read "— pending [portfolio platform]".